A sentence like "Run the weekly compliance scan." can be given to a Claude Managed Agents scheduled deployment (beta) without writing an event object by hand. When the deployment is described in a file, put the sentence below the frontmatter, and it becomes the `user.message` that starts the work in each cron-triggered session. This behavior applies to deployment files used with `ant apply`.